# How to borrow Anthropic's SWE-bench Pro method for your own Claude evaluation

Anthropic measured Claude models for cost and score on SWE-bench Pro, a public software engineering benchmark. Its method is a useful pattern when you evaluate models on your own tasks.

1. **Fix the problem set and say what it is.** Anthropic chose 482 problems that work with its evaluation harness. Those scores cannot be set against the public leaderboard, or against the Claude Opus 5.5 system card, whose results come from `max` effort runs on other problems.

2. **Remove problems that the grader cannot judge.** The Claude Opus 5.5 and Claude Sonnet 5.5 runs were graded in containers that reach only internal package mirrors. One problem needed a live website and three reference solutions broke, leaving 478. The Claude Fable 5.1 and Claude Sonnet 5 figures shown beside them were counted over the same 478.

3. **Price requests as they are metered.** Anthropic treated each request's prior prompt as a cache read and its new tokens as a 5-minute cache write. It took token counts from the runs' usage records and checked them against a customer ledger.

4. **Label estimates.** For Claude Fable 5.2, the same metering was applied to each attempt's token totals instead of request by request, so those costs are estimates. Its comparisons also cover only 463 problems, because its graders had no network access and 15 reference solutions fail without it.

5. **Check for recall from training.** A model judge flagged strong signs of recall on some problems, and Anthropic recounted without them. No comparison changed direction, ties stayed ties, score gaps shifted by under 2 points, and no cost ratio moved by more than 11% of its value. Models might also have seen unflagged problems, so recall remains possible.